# Dividing MCP Tunnel Hardening Among Teams

Hardening an MCP tunnel on Claude Platform (a research preview feature) touches several specialties. The table shows one illustrative way to assign three of the recommended practices. The team names are examples, and the controls are the actual recommendations.

| Example owner | Control | How it is applied |
|---|---|---|
| Identity team | SSO for the organization | Enable it so the identity provider's session controls cover Console admins |
| MCP server developers | OAuth and narrow scope | Require OAuth on every server and expose only needed tools and data |
| Infrastructure team | Limited network reach | NetworkPolicy on Kubernetes, host firewall rules on Compose |

**Identity team.** Tunnels are not the only sensitive objects in the Claude Console. Federation rules and service accounts are managed there too, which is why SSO is on the list: it governs the sessions of the admins able to modify all three.

**MCP server developers.** Each upstream MCP server (a server behind the tunnel) should require OAuth, configured according to the [MCP authorization spec](https://modelcontextprotocol.io/specification/2025-11-25/basic/authorization). The tunnel has its own transport authentication, and OAuth is layered above it as defense in depth. It also allows authorization per user at the data layer. These developers decide as well what a server offers, and the answer should be only the tools and data that its purpose requires.

**Infrastructure team.** The proxy and cloudflared, which run in the tunnel stack, should be able to reach the destinations named in the tunnel's network requirements and no others. The enforcement mechanism depends on whether the stack runs on Kubernetes or on Docker Compose.